A student writing a small typed client for Claude in her spare time reaches the setting that concerns resuming after a stop. She is unsure whether to model it as a plain true-or-false flag, a long enumeration, or something else.

In the beta Messages API of the Claude API, the setting is `BetaResumptionParam`, and it is a union of two named types:

```
BetaResumptionParam = BetaResumptionEnabled or BetaResumptionDisabled
```

To mirror the reference, her client defines two variants, one for enabled and one for disabled, with no third option. She should keep it separate from a similarly named type, `BetaStopDetailsResumption`, which reports whether a stop has a token (`BetaResumptionAvailable`) or has none (`BetaResumptionUnavailable`). "Enabled" and "disabled" belong to the parameter; "available" and "unavailable" belong to the stop details.